An account manager at a small agency handles five clients with five different aims: one wants to be better known, one wants sales contacts, one is releasing an app, one is losing subscribers and one is hosting an online talk. A single scorecard fits none of them well.

The `campaign-plan` skill in Anthropic's marketing plugin (anthropics/knowledge-work-plugins) organizes success metrics by campaign type. It lists five types: awareness, lead generation, product launch, retention/engagement, and event/webinar. Each has its own table of metrics and what they measure, supporting the skill's Measure step: defining how you will know the campaign worked. Reach/impressions appears under awareness, for example, and attendance rate under event/webinar.

The plugin installs with:

```bash
claude plugin marketplace add anthropics/knowledge-work-plugins
claude plugin install marketing@knowledge-work-plugins
```

Running `/campaign-plan` then generates a brief that includes success metrics.